Players of a fantasy game talk to characters whose lines stream onto the screen. Occasionally the first event is slow to arrive and names a backup model, and the programmer wonders whether her client must reconnect or erase displayed dialogue.

Neither is needed with server-side fallback on the Claude API (beta, header `server-side-fallback-2026-07-01`), where a fallback model answers after a refusal. The retry continues on the same stream, and nothing already received is withdrawn.

The slow start matches a refusal that came before any output. In that case the first event waits for the fallback attempt to start, `message_start` names the fallback model, and a `fallback` block marking the handover comes ahead of the answer.

Her parser should expect that block to be just a `content_block_start` followed by a `content_block_stop`. No deltas arrive between them, so code that waits for one will never see it.